To save colleagues a setup step, a DevOps lead pastes a service API key directly into the configuration of a tool bundle he is about to publish for Claude Desktop. He pictures the key sitting on the one deployment server where the tool is needed.

It would spread much further. When an MCP server is delivered in a Claude Desktop marketplace plugin, a secret in the plugin's `.mcp.json` file reaches every device that installs the plugin. It also reaches every host where a user starts an SSH remote session, since Claude Desktop copies the plugin there. A secret in the plugin's `hooks` directory can reach the same devices and hosts.

Before moving a server from `managedMcpServers` into a plugin, he should read through `.mcp.json` and the `hooks` directory and decide whether each secret may be present on all of those machines.